Equibles is a plugin listed in the Claude marketplace for stock research on live market data. Its listing names the ground it covers: prices, options, financials, filings with line citations, earnings calls, 13F and insider ownership, screens and valuations. The listing opens its description with the phrase "Stock research on live market data" and offers the plugin through an "Add to Claude" link.